The MCP inspector, the package `@modelcontextprotocol/inspector`, is the tool that the build-mcpb skill in the mcp-server-dev plugin uses to test a server before it is packed into an MCPB, a bundle of a local MCP server and its runtime. The skill runs the server directly over stdio and probes it with the inspector, passing the launch command `node server/index.js` as arguments.

```bash
npx @modelcontextprotocol/inspector node server/index.js
```